**Priority Tier: not available for Claude Sonnet 5.6**

Priority Tier can't be used with Claude Sonnet 5.6, because the model doesn't support it. This matters to teams that hold a Priority Tier commitment and are migrating from Claude Sonnet 4.6, Claude Sonnet 4.5, Claude Sonnet 4 or Claude Haiku 4.5. They have to plan capacity for Claude Sonnet 5.6 without counting on the commitment, even if all their migrated requests succeed.